Migration to the "Custom" role in Claude Enterprise puts members under the permissions of custom roles, and it should happen only when the rest of the setup is ready. The prerequisites are creating the custom roles, configuring admin and connector permissions if the organization uses them, creating groups, and verifying that all members are assigned to groups. Members who are moved before this work is finished immediately lose their previous role and access to all governed features.